**The `input_schema` section of a Claude tool**

`input_schema` is the part of a Claude tool specification that describes the parameters of the function Claude can call. It uses standard JSON Schema format, a widely used data validation specification. Each argument in it carries type information and a detailed description. In this Python excerpt, the `date_format` argument has both:

```python
"input_schema": {
    "type": "object",
    "properties": {
        "date_format": {
            "type": "string",
            "description": "A string specifying the format of the returned datetime. Uses Python's strftime format codes.",
            "default": "%Y-%m-%d %H:%M:%S"
        }
    },
    "required": []
}
```